**Q: I step away from Claude Code for a while, come back, and have no idea where I left things. Is there anything built in that reminds me?**

There is a recap feature, which arrived in Claude Code 2.1.108. Its job is to provide context when you return to a session. You can configure it in `/config`, and you can ask for a recap yourself by running the slash command:

```
/recap
```

One condition applied in that release: if telemetry was disabled, you could force the feature on with the `CLAUDE_CODE_ENABLE_AWAY_SUMMARY` environment variable.